**Q: I funnel all leftover resumption tokens into a nightly batch. Any token type that can't go?**

Our app calls Claude on `/v1/messages` with Resumable Messages enabled and collects tokens from turns that didn't finish. Some came from refusals and are labeled `available_on_other_model`.

**A:** Those are the ones to pull out. With Resumable Messages (beta, header `resumption-2026-10-08`), a refusal on `/v1/messages` can return an `available_on_other_model` token, used for retrying on another model. The Message Batches API doesn't accept it, so send it to `/v1/messages`. Reconsider the rest of the nightly job as well. A turn should be resumed on the endpoint where it paused, and shifting one from `/v1/messages` into a batch might fail with `resumption_token_unusable`.